**What format do the per-case transcripts use? I want to click through from a score to the conversation behind it.**

For a Claude app eval in the `/claude-api build-eval` layout, each case's full conversation is saved as `traces/<id>_rep<k>.json`, with the case id and repetition number in the name. The file is a JSON list of turns shaped `{role, content, thinking?, name?, attachments?}`, where a question mark means the field is optional.

Five values are valid for `role`: `system`, `user`, `assistant`, `tool_call` and `tool_result`. A minimal trace looks like this:

```json
[
  {"role": "system", "content": "You are a helpful trading assistant."},
  {"role": "user", "content": "What's AAPL trading at?"},
  {"role": "assistant", "content": "AAPL is trading at $187.42."}
]
```